The MCP Enterprise Interest Group keeps every discussion and session protocol-focused and vendor-neutral. This Model Context Protocol (MCP) community group is not a venue for product pitches or vendor-specific marketing. Its participants take part as practitioners who share deployment experience and requirements, and they do not act as representatives promoting commercial solutions.